**I raced through a Claude Academy course that's listed as 4 hours, and I was done well before that. A colleague told me I need to log the full time or I won't get the badge. Is that right?**

Your colleague is mistaken. The duration shown on a Claude Academy course, such as 4 hours, is an estimate meant to help you plan your time. Completion is based on working through the lessons and passing the quizzes, and time spent isn't part of it. Finishing faster than the listed duration still earns you the completion badge, so there's no reason to leave a lesson open to run up the clock.